**Q: Does turning on Ultracode still bump effort to `xhigh`? And how do I check whether a session can even run it? Claude Agent SDK, TypeScript.**

Since version 0.3.284 it doesn't switch to `xhigh`. That release of the Claude Agent SDK for TypeScript changed this call to keep the current effort level:

```ts
applyFlagSettings({ ultracode: true })
```

One side effect needs care: an `effortLevel` that changes the level without `ultracode` turns Ultracode off.

The same version added two fields to `getSettings()`. `applied.ultracodeAvailable` says whether this session can run Ultracode. `applied.ultracodeRequested` says whether it is requested, independent of whether it is in effect, so a true value there doesn't confirm that Ultracode is running.